If a member cannot open a certain file or conversation in the tool where it lives, that content will not appear in the member's results when searching through Claude's "Ask Your Org" project. Every person signs in to connectors using personal credentials, and the security controls and policies the organization already has in place govern the data access. This property of enterprise search, a Team and Enterprise plan feature, is called being permission-aware.